`deal-context.md` is the first file that Claude is told to read when the integration-management skill, from the corporate-legal plugin in Anthropic's claude-for-legal repository, runs with `--init`. It sits in the folder for the deal:

```
~/.claude/plugins/config/claude-for-legal/corporate-legal/deals/[code]/deal-context.md
```

If the file is not found, the skill instructs Claude to ask for the deal code name, target company, close date, deal lead and outside counsel, and then to write those details into a new `deal-context.md`.